Moving elements in the terminal distract Diego, a freelance web developer. He also keeps reading gray hint text that he didn't ask for, scrolls past build output when picking files, and gets replies to quick shell commands that needed none.

Claude Code has an interface setting for each annoyance:

- `prefersReducedMotion` reduces or turns off spinner, shimmer and flash animations.
- `promptSuggestionEnabled` can hide the grayed-out prompt suggestions in the input box.
- `respectGitignore` keeps gitignored files out of the `@` file picker.
- `respondToBashCommands` can stop Claude from responding after a `!` shell command runs.

All four are valid in any settings file: `~/.claude/settings.json` (user), `.claude/settings.json` (project), `.claude/settings.local.json` (local) or the managed settings an organization deploys. Diego chooses the user file.